Priya runs the small engineering team behind a recipe app, and she has spent a week polishing the instructions her app sends to Claude through the Claude API. The wording reads well, yet she cannot say whether it holds up when thousands of home cooks start typing.

She is doing only half of the job. Building a reliable AI application on Claude takes two practices that complement each other. Prompt engineering supplies techniques for writing better prompts, and that is where her week went. Prompt evaluation measures how well those prompts actually work, and that part is missing.

Her next step is to keep refining the prompt with engineering techniques while also putting it through automated tests, so that she has a measurement of its performance alongside her impression of its quality.